Which retrieval weakness a RAG system shows points to the fix, following the Claude Cookbook's contextual retrieval guide of September 13, 2024. When chunks lose their meaning after being split from a document, the "isolated chunk" problem, the answer is contextual embeddings. If queries depend on specific keywords that embedding search overlooks, hybrid search with BM25 picks them up. Where the final choice among candidates needs finer relevance scoring, the technique to add is reranking.